Kenji, an IT administrator at an architecture software company, wants to edit the default Claude Code rules for access groups. His first attempt passes the word "default" as a group ID to the per-group call, which is a guess he is not happy with.

The Anthropic TypeScript SDK gives the default a resource of its own. Within Claude Code managed settings, the RBAC (role-based access control) group default is at `client.beta.organization.claudeCode.managedSettings.rbacGroupDefault`, in the beta namespace. `retrieve` reads it with GET on `/v1/organizations/claude_code/managed_settings/rbac_group_default`, and `update` changes it with POST on that path. Neither accepts an ID argument, so Kenji passes just the request parameters:

```typescript
const before = await client.beta.organization.claudeCode.managedSettings.rbacGroupDefault.retrieve({ ...params });
const after = await client.beta.organization.claudeCode.managedSettings.rbacGroupDefault.update({ ...params });
```

Both values have the type `BetaClaudeCodeRBACGroupDefaultManagedSettings`.